**Q: After upgrading the TypeScript Agent SDK, my subagent transcript viewer shows extra rows and the pagination has shifted. I use `getSubagentMessages()`. Did something change?**

Yes, in version 0.3.285 of the Claude Agent SDK for TypeScript. `getSubagentMessages()` was changed to also return the messages that a subagent read while it ran, such as a message sent to it. Those are likely your extra rows. The `offset` and `limit` values count these rows too, which explains the shifted pages: the same `offset` can land at a different point in the transcript than it did before 0.3.285. Review any paging code written against the older row counts.